**Narrow accessor tools for the Claude API**

A narrow accessor is a tool that returns the specific record a task needs, in contrast to a broad tool that dumps a whole data set. When designing tools for a Claude API application, prefer the narrow form to save input tokens:

```
get_policy(claim_id)    # preferred: narrow accessor
get_all_policies()      # broad data dump
```

Tools that return lists should also accept `limit`, `fields` and `date_range` parameters, which give the model a way to request a smaller result.